**`sheet.cells_*` attributes and `office_agent.cell_edit_collision_total`**

`sheet.cells_read`, `sheet.cells_written` and `sheet.cells_copied` record the cells read, written and copied by a tool call in Office agents. They appear on `agent.tool_execution` spans for the Excel surface only, where `agent.surface` is `sheet`. Excel also produces `office_agent.cell_edit_collision_total` span events, which appear when a user is mid-cell-edit while a tool tries to write. Both are part of the traces sent to a custom OpenTelemetry collector by Claude Enterprise organizations and by Amazon Bedrock, Google Vertex AI or gateway deployments.